Ctrl+Shift+Enter, or Cmd+Shift+Enter on macOS, is a shortcut that Claude Code 2.1.334 added to the VS Code extension. It gives the "allow more" answer to a permission prompt in places where the prompt previously asked for a click. The same changelog entry also made the prompt's ignored-key notices reach VoiceOver sooner.